`AnthropicGoogleCloud`, the TypeScript client in `@anthropic-ai/google-cloud-sdk` for Claude Models on Google Cloud (Anthropic managed), authenticates with a Google bearer token and picks its origin in a fixed order. An explicit `bearerTokenProvider` function comes first. Next is a `googleAuth` or `authClient` object from the google-auth-library package. Application Default Credentials (ADC) are the last step in the order.